A council officer drafting a plan for her town's late-night venues wants a document that shows what dance music contributes to the UK, both in money and in culture. One yearly publication aimed at people in her position is the "State of Electronic Music" report. It documents the cultural and economic impact of the UK's electronic music sector, which Anthropic's case study values at £2.4 billion, and it is written for policymakers. The report comes from a partnership between Audience Strategies and the Night Time Industries Association (NTIA). Anthropic's customer case study lists Audience Strategies as a small entertainment-industry company located in Europe and names Claude Enterprise as the product it uses. The company brought Claude into the research and writing workflow behind this annual report.